**Authorization servers with a non-matching issuer in the MCP Inspector**

Some authorization servers publish an issuer that doesn't match, and Microsoft Entra ID's multi-tenant endpoints are a known case. For connecting through one of these, the MCP Inspector web client has a per-server OAuth option named **Skip issuer metadata validation**. Two conditions must both hold before turning it on: the authorization server is trusted, and the mismatch is something it is already known to publish.